The Claude apps gateway is a self-hosted control plane, meaning a management layer that an organization runs itself, for Claude Code deployments. It supports running Claude Code on three cloud providers: Amazon Bedrock, Google Cloud, or Microsoft Foundry. With the gateway in place, an organization manages its Claude Code deployment on the cloud provider it uses.